**Finding out which integration tools the company restricts**

Diego, a new hire, notices that one tool from his team's ticketing integration interrupts him for approval every time, while Claude never uses another. He wants a way to see the rule behind each.

His organization has set per-tool controls on a claude.ai connector, an MCP server connected through claude.ai. A tool can be set to `ask`, which requires approval on each call, or to `blocked`, which hides it from Claude. Claude Code reads these settings at startup and enforces them locally, except in the Claude desktop app's local and SSH sessions.

Diego works in the terminal, where Claude Code fetches connectors itself, as it also does in VS Code, JetBrains and Agent SDK sessions. In such sessions this command shows which setting applies to each tool on a connector:

```
/mcp
```